**Q: I added a runtime check on an API response in anthropic-sdk-typescript so users get a clearer error. Surely that's an improvement?**

REVIEW.md flags it as Important if the code could go on without it. The rule covers new runtime checks of an API response, including a model's tool input, and new runtime type checks of input the caller's types cover. A clearer error for a value that would fail anyway is not a reason, nor is being more idiomatic or more robust.

Four cases are exempt:

- a null check on an optional value;
- a value deciding a security or permission question;
- a tool runner parsing a model's tool input into the tool's declared type;
- reading into an error body that may not be an object, where the read would otherwise throw (the fields read still pass through as-is).